The `.backend()` method on `AnthropicOkHttpClient.builder()` accepts a platform-specific `Backend` implementation in the Anthropic Java SDK, which is how a client is set up for a cloud platform. Each `Backend` comes from a separate dependency, and that dependency is installed next to the base `anthropic-java` artifact at the same version. With Microsoft Foundry as the platform, the Gradle entries and the client look like this:

```kotlin
implementation("com.anthropic:anthropic-java:3.27.0")
implementation("com.anthropic:anthropic-java-foundry:3.27.0")
```

```java
AnthropicClient client = AnthropicOkHttpClient.builder()
    .backend(FoundryBackend.fromEnv())
    .build();
```